Managed Agents accept Agent Skills by either of two routes. The first attaches skills to the agent itself, through the agent's `skills` array. The second loads them from a GitHub repository that is mounted on the session. Agent Skills are packages of instructions, metadata and optional scripts or templates that Claude uses automatically when they fit the task. The usage differs from the Messages API, where each Skill's `type` and `skill_id` are listed in `container.skills` alongside the code execution tool.